**Does updating `allowed_hosts` append to the list? I want to send just the new hostname and leave everything else on my Claude Tag Bundle credential alone.**

It doesn't append. In the Claude Tag API (beta, Claude Enterprise organizations only), each list that you send in a credential update replaces the stored list. Send the full set of hosts that you want the credential to end up with, old ones included. The same rule applies to a list of path prefixes.

Fields work differently when you omit them: anything that you leave out keeps its value. One update operation covers rotating the secret and changing the credential's name, hosts, or paths. Since you're adding a host, the request must also include the secret.